`resources.github_repository` describes a GitHub repository attached to the sessions of a deployment, as read by the `anthropic_beta_deployment` data source of the Anthropic Terraform provider. It has three read-only attributes: `url`, the GitHub URL of the repository; `checkout`, the branch or commit to check out; and `mount_path`, the mount path in the container. The mount path has a default that uses the repository's name:

```
/workspace/<repo-name>
```